# Worked example: a Claude Code plugin with a dependency, managed from the shell

Suppose the marketplace plugin `formatter@your-org` declares another plugin as a dependency, meaning a plugin it needs. The whole lifecycle can run from your shell without a Claude Code session, and the `claude plugin` commands edit the same settings as the `/plugin` panel.

**Install for the project.** `install` acts on user scope by default, so the scope has to be named:

```bash
claude plugin install formatter@your-org --scope project
```

Claude Code installs and enables the declared dependency at the same scope, project in this case, and names it in the success message.

**Turn it off and on again.**

```bash
claude plugin disable formatter@your-org
claude plugin enable formatter@your-org
```

Neither line passes `--scope`, although both accept it. Without the flag, `disable` and `enable` pick the most specific scope whose settings already list the plugin. The `enable` call also switches on dependencies that are installed but disabled. Had the dependency not been installed, the enable would fail with a message telling you to install it first.

**Uninstall.** Like `install`, `uninstall` falls back to user scope, so repeat the flag:

```bash
claude plugin uninstall formatter@your-org --scope project
```

**Clean up.** The dependency that Claude Code installed automatically is still present after the uninstall. It stays until you run:

```bash
claude plugin prune
```